**Env vars versus the saved `tui` setting in Claude Code: which takes priority at startup?**

The environment variables do. Claude Code goes through an ordered list of rules and starts in the renderer of the first one that matches. The top two are:

1. `CLAUDE_CODE_DISABLE_ALTERNATE_SCREEN=1` or `CLAUDE_CODE_NO_FLICKER=0` selects the classic renderer.
2. `CLAUDE_CODE_NO_FLICKER=1` selects fullscreen rendering, which is a research preview.

A saved `tui` setting sits lower than both. So with `CLAUDE_CODE_DISABLE_ALTERNATE_SCREEN=1` and `CLAUDE_CODE_NO_FLICKER=1` set together, you start in classic. Two kinds of session skip the list altogether: attached background sessions render fullscreen, and other sessions in screen reader mode use the classic renderer.